A university researcher wants to move past chatting with Claude and build a larger setup around her lab's questions, but her grant has no line for API usage. She asks whether Anthropic offers any support for academic work of this kind.

Anthropic's AI for Science program is the one to look at: it gives researchers free API credits. The Claude Academy course AI Fluency for Scientists (beta) mentions it in connection with a university lab that is featured through the program. That lab was choosing genes for a screen on primary cilia, the antenna-like structures on cells, and its setup went further than a chat, with Claude working from a map of how molecules relate to each other.